"Why does our Ruby version need no lookup table?" asks a developer porting a wedding-speech drafting site to TypeScript. Both versions show the speech growing live, but the port has nowhere to keep each in-progress message.

The cause is a difference among the SDK accumulator helpers for event deltas in Claude Managed Agents (beta). Event deltas are the `event_start` and `event_delta` events that preview an `agent.message` during generation. All of the helpers handle the content-block `index`. Only some also track which event a preview belongs to:

- **Go, Java, Ruby, C#:** the helper keys the accumulating preview by the event's `id` (`ID` in C# and Go).
- **Python, TypeScript, PHP:** the developer keeps that map.

The TypeScript port therefore needs its own map from event `id` to preview, and it folds every delta into the entry for that delta's `id`.